**My Claude citations vanished after I asked for JSON only. Why?**

*Citations are enabled on my documents and the call goes through fine, yet the response has hardly any. My system prompt says "Return only a JSON object, no other text." Related?*

That prompt is a known cause. With citations enabled in the Claude API, a prompt demanding only JSON doesn't trigger an error. The request succeeds, but the response might hold few citations or none. This applies whether the instruction is in the system prompt or in a user message, so avoid it in both.

To end up with structured data anyway, ask Claude to write one line per field in the form "field: value" and to cite the document for each line. Then convert those lines into your own data structure in code.